A sales manager at a small furniture wholesaler spends her mornings drafting emails in Claude and then jumping to another browser tab to check which deals are still open. She wants to ask about her customers and change records from the same conversation.

The Pipedrive connector, listed in the Claude marketplace, is meant for this. Pipedrive is a CRM, a system that stores customer and sales records, and the connector links Claude directly to it. Once it is added, she can find deals, update records, manage activities and work with live CRM data by writing ordinary sentences. The listing describes the purpose as searching customer information, updating records and completing everyday sales tasks without switching between applications. She adds it with the listing's "Add to Claude" button and then types her requests in natural language.